Haiku 4.5 (Claude Haiku 4.5) as the executor, the model that performs the task in the beta advisor tool, accepts advisors from the Mythos, Fable and Opus families. An advisor is the model that it consults for strategic guidance. The valid IDs in those families are:

- Mythos: `claude-mythos-5-2`, `claude-mythos-5-1`, `claude-mythos-5`
- Fable: `claude-fable-5-2`, `claude-fable-5-1`, `claude-fable-5`
- Opus: `claude-opus-5-6`, `claude-opus-5-5`, `claude-opus-5`, `claude-opus-4-8`, `claude-opus-4-7`, `claude-opus-4-6`

An invalid pair returns a `400 invalid_request_error` that names the pair.